Every field on the internal request form is marked required, whichever cloud is picked. A developer at a freight-quote chatbot company built the form to collect encryption key details, and teammates on AWS keep typing "n/a" into the vault box.

The form can be shorter. When the Claude Platform Admin API registers a customer-managed encryption key (CMEK) as an external key, `provider_config` holds `type` plus fields that depend on the cloud. AWS KMS needs one, `kms_arn`. Google Cloud KMS also needs one, `key_name`, set to the full key resource name. Azure Key Vault needs three: `vault_uri`, `key_name`, and `tenant_id`. These are the Python values to pass as `provider_config` in `client.organization.external_keys.create()`:

```python
aws = {"type": "aws", "kms_arn": "<key-arn>"}

gcp = {
    "type": "gcp",
    "key_name": "projects/<your-project-id>/locations/<region>/keyRings/<your-keyring-name>/cryptoKeys/<your-key-name>",
}

azure = {
    "type": "azure",
    "vault_uri": "https://<your-vault-name>.vault.azure.net/",
    "key_name": "<your-key-name>",
    "tenant_id": "<your-tenant-id>",
}
```